`rbac_group_id` can't appear in the same `group_by` as a project or project tag in the Usage and Cost Analytics API (beta header `analytics-usage-cost-2026-08-24`), and such a request can't filter with `rbac_group_ids` either. A second rule concerns `ending_at`, the end of the range. It is required when the request sets `time_bucket_width` or also groups by another dimension such as `model`. A request that groups by project or project tag and breaks either rule returns a `400` error.